In a restrictive network, an admin rolling out the Claude in Chrome browser extension has more to permit than the hosts used for chat (`claude.ai`, `api.anthropic.com`, `platform.claude.com`). Connections to standard telemetry services must be let through, and so must the connection to a bridge endpoint that the extension shares with Claude Desktop. The address of that bridge is `wss://bridge.claudeusercontent.com`.